**I run ads on Quora and use Claude a lot. Is there anything in the Claude marketplace built specifically for Quora advertising?**

Yes. Quora Ads Optimizer - Automations.app is a plugin in the Claude marketplace, and the company behind it is Automations.app. According to its listing, it supplies Quora Ads skills across most of the work an advertiser does on that platform: targeting by question, topic and keyword, Promoted Answers, ad creative, bidding, conversion tracking, attribution, reporting and campaign optimization. The listing offers an "Add to Claude" button for adding the plugin.